An agent's very first Claude Managed Agents session can start with house rules already on hand if the memory store (public beta, text documents kept across sessions) is filled in advance. This seeding step is optional. The Python SDK call takes the store's ID positionally in first place and creates the memory at the `path` supplied, failing with `409` if one is already there:

```python
client.beta.memory_stores.memories.create(store.id, path="/formatting_standards.md", content="All reports use GAAP formatting. Dates are ISO-8601...")
```

Secrets don't belong in seeded content, because memories are returned verbatim into later sessions.